A brewery-management software company wants a history table of its Claude ceilings, covering a staging organization, a production organization and their workspaces. The developer must pick a column to join on, and the readable label looks tempting.

In Rate Limits API data, the right key is `group.id`, the opaque `rlg_`-prefixed identifier inside each entry's `group` object. It never changes, and a group has the same `id` in every organization and on every workspace override.

The other candidates are unstable:

- The entry's own `id` differs for each organization, so staging and production rows wouldn't match.
- `models` changes when Anthropic moves a model between groups.
- `display_name`, such as `Claude Sonnet 4.x`, is a display-only label that might change, and only `model_group` entries have it.

The table can store `display_name` for showing on screen while every join uses `group.id`.